**Q: Our backend is split across Java, Rust and Go services. I've got one Claude beta working in each, and now a second has to ride along. What changes?**

Each of the three Claude SDKs spells it differently. Java chains one call per beta name:

```java
.addBeta("feature1").addBeta("feature2")
```

Rust accepts both names in a single call:

```rust
.betas(["feature1", "feature2"])
```

Go uses a typed slice of `anthropic.AnthropicBeta` in the `Betas` field:

```go
Betas: []anthropic.AnthropicBeta{"feature1", "feature2"}
```

Swap `feature1` and `feature2` for the exact documented beta names. Keep calling through the beta namespace, which is `client.beta()` in Java and Rust and `client.Beta` in Go. The SDK builds the `anthropic-beta` header from the names you list.